**Q: Checking my understanding: each predefined subagent returned by `anthropic_beta_agent` gives me just an ID and a version, and the version is numeric. Correct?**

Yes. In the Anthropic Terraform provider's `anthropic_beta_agent` data source, every entry of `multiagent.multiagent_20261001.subagents.enabled.predefined_agents` has two read-only attributes: `id`, a String, and `version`, a Number. Predefined agents are saved agents that the retrieved agent can spawn as session threads, each resolved to a specific version.

This output collects the pairs from a data source named `example`:

```hcl
output "predefined_subagents" {
  value = [
    for a in data.anthropic_beta_agent.example.multiagent.multiagent_20261001.subagents.enabled.predefined_agents :
    { id = a.id, version = a.version }
  ]
}
```

The path runs through `multiagent`, which is null for a single-threaded agent. The `agent` entries in `multiagent.coordinator.agents` have the same two attributes with the same types.